`wslInheritsWindowsSettings` is a Claude Code key in the enterprise and managed settings group. It has WSL read managed settings from the Windows policy chain. Managed settings are the ones an organization deploys, and they are also the only place where this key can be set. User (`~/.claude/settings.json`), project (`.claude/settings.json`) and local (`.claude/settings.local.json`) files are outside its scope.